Imagine that a company links its Claude organization (its organization account with Anthropic) to the user profile you keep for it, and that on the same day an individual signs in to your app with a Claude account. Claude Platform OAuth, currently in beta, records both events as links to your app and gives both records an `ocon_` ID, so that prefix is common to the two. The company's record is a customer's connection. The individual's record is a sign-in connection.